**I'm reviewing who can do what in a workspace. When the Claude API lists the service accounts in it, do I get their roles too, or just IDs?**

You get the roles in the same response. Every entry returned by the beta List Service Account Workspace Members endpoint (`GET /v1/organizations/workspaces/{workspace_id}/service_accounts`) includes a `workspace_role` field, which is the service account's role in that workspace. One such value is `workspace_admin`:

```json
"workspace_role": "workspace_admin"
```

For a review, remember what the list omits: the implicit default-workspace membership and memberships of archived service accounts. The call requires an `org:admin`-scoped OAuth access token and does not accept Admin API keys.